**We archived a few workspaces last month and now they're gone from the API listing. Were they deleted?**

Their absence from that listing is expected and doesn't show that they were deleted. The Claude API's List Workspaces endpoint (`GET /v1/organizations/workspaces`, in the beta organization API) skips archived Workspaces unless you ask for them. The optional boolean query parameter `include_archived` controls this, and its default is `false`. Set it to `true` and archived Workspaces are returned as well:

```bash
curl "https://api.anthropic.com/v1/organizations/workspaces?include_archived=true" \
    -H 'anthropic-version: 2026-10-21' \
    -H "Authorization: Bearer $ANTHROPIC_API_KEY"
```

The setting matters even when you filter by specific Workspace IDs with `ids[]`, since `include_archived` still applies there.